**Would re-enabling Inference hooks at the organization level be a quick way out of a tripped breaker?**

It gets you halfway. In a Claude Enterprise organization, turning **Allow for your organization** back on in **Data and privacy** settings does clear a tripped circuit breaker, the safeguard that stops enforcement after sustained failures from your AI security server. The same action forces **Enforce verdicts** off, even if enforcement was on before. You end up with no trip and no inspection: your server isn't contacted until you open the Inference hooks settings page and enable **Enforce verdicts** again.

The shorter route skips the organization switch. Fix the server and turn **Enforce verdicts** back on, which resets the breaker.